Tomás, a procurement specialist, has heard nothing from a fabricator since the bid deadline. He asks how late they are, whether a reply is buried in his inbox, and whether he can mark them out.

The Claude for Manufacturing supplier-quote-request skill computes days past due in code, from today's date and the due date, and puts the number in the figures block, where the run reports its counts.

With M365 connected, the inbox may be searched read-only for the event reference. A search that finds nothing is reported as "no reply found by search", and nothing is inferred from that miss.

Silence also does not change the fabricator to `declined`. That status is reserved for a supplier who said in writing that it will not bid, so a supplier past due with nothing received is `no response`.